A platform engineer is filling in a request template in her team's HTTP testing tool so that anyone can pull the list of Claude groups. The template has a table of headers with a "required" checkbox beside each, and she has to decide which boxes to tick.

For the Claude API's List Compliance Groups endpoint (`GET /v1/compliance/groups`), `anthropic-version` is a required string header and `x-api-key` is an optional string header. She ticks the box for `anthropic-version` and leaves `x-api-key` unticked.

The documented example request sends `anthropic-version: 2026-10-21`, omits `x-api-key`, and passes a compliance API key in an `Authorization` header:

```bash
curl https://api.anthropic.com/v1/compliance/groups \
    -H 'anthropic-version: 2026-10-21' \
    -H "Authorization: Bearer $ANTHROPIC_COMPLIANCE_API_KEY"
```

Her template can mirror those two header lines.